# Worked example: fixing `calc.py` with Claude Managed Agents

The file `calc.py` has two planted bugs, and `test_calc.py` has three assertions that catch them. The goal is for a Claude Managed Agents agent, driven from the Python SDK, to turn the tests green.

The agent comes first. It uses `claude-sonnet-5-5`, the default model of the April 8, 2026 Claude Cookbook tutorial, and the `metadata` dict is optional.

```python
agent = client.beta.agents.create(
    name="cookbook-iterate",
    metadata={"anthropic_cookbook": "claude-cookbooks/cma-iterate-fix-failing-tests"},
    model="claude-sonnet-5-5",
    system="Run the tests, read the failures, fix the code, repeat until green.",
    tools=[{
        "type": "agent_toolset_20260401",
        "default_config": {
            "enabled": True,
            "permission_policy": {"type": "always_allow"},
        },
    }],
)
```

That toolset supplies eight built-in tools: bash, read, write, edit, glob, grep, web_fetch and web_search. With `always_allow`, none of them pauses for confirmation.

Each local file is then uploaded through the Files API, which returns an object whose ID gets mounted when the session is created:

```python
calc_file = client.beta.files.upload(
    file=("calc.py", Path("calc.py").read_bytes(), "text/x-python")
)
```

Once `session` exists with both files mounted, the task goes in as a `user.message` event. The server-sent event stream is opened before the send, because a send that precedes it risks missing events in the race window, while one made inside the `with` block is guaranteed to be observable.

```python
with client.beta.sessions.events.stream(session.id) as stream:
    client.beta.sessions.events.send(
        session_id=session.id,
        events=[{
            "type": "user.message",
            "content": [{
                "type": "text",
                "text": "Copy both files from /mnt/session/uploads into /mnt/user, "
                        "fix calc.py until every test passes, and write it to "
                        "/mnt/session/outputs/calc.py.",
            }],
        }],
    )
    for ev in stream:
        if ev.type == "session.status_terminated":
            break
        if ev.type == "session.status_idle" and ev.stop_reason and ev.stop_reason.type == "end_turn":
            break
```

After the turn ends, a second `user.message` to the same session has the agent re-run all the assertions and print the final `calc.py`. This check exposes an over-fix or a regression made after the last in-loop test run.